High, Medium or Low is the rating, backed by an explanation, that an equity research initiation report gives to each of five competitive pressures: new entrants, supplier bargaining power, buyer bargaining power, substitutes and rivalry within the industry. That framework is Porter's Five Forces. Three key industry trends come next, each described along with its impact. Both items make up Industry Dynamics in the initiating-coverage skill's report template, which Anthropic keeps in the equity-research plugin of the anthropics/financial-services GitHub repository.